**Thinking and tool use in the Claude API**

The Claude API lets a request turn on thinking and supply tools at the same time. Thinking is reasoning that can appear as `thinking` content blocks in a response, and in a tool workflow it lets Claude work out which tool to pick and what to make of the results that come back.

Two rules govern the combination. The first concerns `tool_choice`, the parameter that controls whether a tool gets called. Manual extended thinking, the legacy mode set with `thinking: {"type": "enabled"}`, permits just two settings: `{"type": "auto"}`, which is the default, and `{"type": "none"}`. Forcing a tool call is therefore unavailable in that mode. Adaptive thinking, set with `thinking: {"type": "adaptive"}`, does accept forced tool use, apart from certain models that reject it. On a model that accepts it, the forced call comes without any thinking: the tool call is the first thing in the response, and no `thinking` block appears.

The second rule concerns conversation history. When your code returns a tool result, the `thinking` blocks from the last assistant message have to go back to the API too. Sending the response's entire `content` array, unmodified, as the assistant message satisfies this requirement.

A related feature is interleaved thinking, in which Claude thinks between tool calls. After a tool result arrives, Claude can reason about it and only then move to the next step.